Claude Managed Agents is Anthropic's suite of composable APIs for building and deploying cloud-hosted agents on the Claude Platform, which is Anthropic's API for firms building on Claude. Its primary users are platform and engineering teams. A firm builds an agent on the platform, and Anthropic runs it as a cloud service. Long-running sessions, scoped permissions, managed credential vaults and full execution tracing are built in.